**Q: `cost-optimize` is done. What's the follow-up command, and does it matter which folder I'm in?**

The follow-up is `hillclimb`, also part of the Claude API skill, and the folder does matter. Start it in Claude Code from the directory that holds your evaluation:

```text
/claude-api hillclimb
```

This command hands the search for savings to Claude Code instead of leaving you to try configurations yourself. The intended sequence is `/claude-api cost-optimize` first, which profiles token use and applies the levers starting with caching, and `/claude-api hillclimb` second. Two setup choices decide whether the result deserves trust: keep a split of tasks that the search never reads, and run the baseline several times before the first change is made.